Two components had to be in place on self-managed SSH hosts ahead of the desktop update of 2026-12-08, or updated computers might fail to start or reach SSH sessions there. One was the SSH helper whose version starts with b64ef881a84f, and the other was Claude Code 2.1.337. The task fell to administrators who install the pair by hand or run their own mirror. The release that set this requirement, and bundled that same Claude Code version, was Claude Desktop v18.57950.1.